Information about models comes back as the type `anthropic.ModelInfo` in the Anthropic Go SDK (anthropic-sdk-go). For one model whose ID is already known, the request is GET /v1/models/{model_id} and the method is `client.Models.Get`. For a listing of models, the request is GET /v1/models, the result is a `*pagination.Page[anthropic.ModelInfo]`, and the method is `client.Models.List`. An `error` is the second return value in both cases.

```go
// modelID is a string; query is an anthropic.ModelGetParams
info, err := client.Models.Get(ctx, modelID, query)

// params is an anthropic.ModelListParams
page, err := client.Models.List(ctx, params)
```